A developer weighing Claude Sonnet 5 against Claude Opus 5 will consult two documents to read Anthropic's detailed documentation of both, because the models are written up separately. For Claude Sonnet 5 the link is https://www.anthropic.com/claude-sonnet-5-system-card, and for Claude Opus 5 it is https://www.anthropic.com/claude-opus-5-system-card. Their titles are Claude Sonnet 5 System Card and Claude Opus 5 System Card.